**Q: First week with Claude. I don't need the biggest model or the tiniest, just something balanced. Which ID do I pass?**

Pass `claude-sonnet-5-6`, the ID for Claude Sonnet 5.6. A request for a "balanced" Claude model resolves to it, and so does the word "sonnet" with no version number. Descriptive phrasings about Sonnet end up in the same place: "cheapest sonnet", "newest sonnet", "latest sonnet" and any similar attribute wording all mean `claude-sonnet-5-6`. Only a named version, such as "sonnet 5.5", points to a different ID. You can look the model up over raw HTTP with the Models API, which reports a model's limits and capabilities:

```bash
curl https://api.anthropic.com/v1/models/claude-sonnet-5-6 \
  -H "x-api-key: $ANTHROPIC_API_KEY" \
  -H "anthropic-version: 2026-10-21"
```